**Q: I `break` out of my Claude streaming loop once I have enough text, and the OpenTelemetry span for that request never finishes. Is this a bug in the Anthropic SDK?**

No, that is how the span's lifetime is defined. A span is the timed record of one operation in a trace. With OpenTelemetry tracing in the Anthropic SDK, a streaming request's `anthropic.messages.create` span ends at one of two moments: when your code has read the entire stream, or when your code closes it. Leaving the loop early does neither, so the span stays open. Whenever you stop reading partway through, close the stream, and the span will end at that point.